**Q: When is a `typeof` or `instanceof` check acceptable in anthropic-sdk-typescript?**

The "Parse, don't validate" rule in its CLAUDE.md leaves type checking to the language's type checker. Check at runtime only where the code can't go on without knowing the type, such as an error code that must be a string to dispatch on. Before adding a check, name in the PR description what real input reaches it and whether the rest of the SDK checks the same value.

Four cases aren't covered: a `null` check on an optional value, a value deciding a security or permission question, a tool runner parsing a model's tool input into the tool's declared type, and reading into an error body that may not be an object, where that read would otherwise throw (its fields still pass through as-is).